**Tool registry refresh on MCP notifications**

A tool registry refresh is the step in which an AI application updates its record of available tools after a Model Context Protocol (MCP) server sends a tool-change notification, named `notifications/tools/list_changed` in protocol version 2026-07-28. The refresh has two effects. Ongoing conversations get access to the most current set of tools, and the LLM can adapt dynamically to new functionality as it becomes available. Because MCP notifications are best effort and may be missed, particularly across transport reconnects, clients should also poll to preserve freshness.